**Q: My agent team's job normally takes around 90 seconds. I put a 45-second budget on the clock line and it ran past it. I thought the budget guaranteed a finish in time?**

It doesn't. In the Claude Cookbook notebook "Multi-agent teams under latency pressure and budgets" (Python, default model `claude-fable-5-1`), a latency budget is a second number on the shared clock line, as in `[elapsed 252s / 600s]`, and that number is all any agent is told about it. Budgets suit longer tasks better than brief ones. When the whole task takes a minute or two, half of that leaves little room to do any of the work, and Claude may overrun the budget rather than abandon the task. The effect may also vary on Claude Opus 5 and earlier models, where it has not been fully tested.